A freelance developer, Tomás, is building a virtual yoga studio on Zoom Video SDK. One part of the call screen refuses to work on his client's account, and he can't tell whether his code or the client's subscription is to blame. Before rereading his code, he wants a short list of things to rule out.

The Zoom Plugin for Claude, in Anthropic's knowledge-work-plugins repository, provides that list in the licensing reference of its video-sdk skill. For licensing and feature-availability problems it gives three questions to ask. First, is the account enabled for Video SDK? Second, which plan or entitlements are enabled for the account? Third, is the developer using UI Toolkit features that require paid add-ons, such as recording, phone or captions? Tomás sends all three to the client's admin, because account-side problems like these often need configuration rather than a code change.